A customer of an online bike shop saw a social post, later read an email, then clicked a search ad and bought. Three specialists each say their channel made the sale.

The question they are arguing over is attribution. The performance-report skill in Anthropic's marketing plugin defines attribution as determining which marketing touchpoints get credit for a conversion. It matters, the skill explains, because buyers typically interact with multiple channels before converting, as this customer did.

The skill covers six common attribution models: last touch, first touch, linear, time decay, position-based (U-shaped) and data-driven. For each one it states how the model works, what it is best for and what its limitation is. Last touch would give the search ad all the credit for the bike sale, first touch would give it to the social post, and linear would divide it equally.